**`display: "omitted"` in a streamed response**

`display: "omitted"` is a thinking setting that leaves the thinking text out of a Claude Messages API stream without removing the events themselves. Each `thinking` content block still streams one or more `thinking_delta` events, the deltas that would carry a summary under `display: "summarized"`. In every one of them, the `thinking` string is empty. A stream handler should expect these events and should not look for readable text in them.